Project numbers are what Anthropic wants for Google Cloud projects that use Claude, alongside the IDs of Azure subscriptions, AWS accounts and your company's other Claude organizations. Cloud admins hold those. Your product team answers a different set of questions: if anything built on Claude has users outside the company, if those users are able to prompt the model, and what link and short description identify the product. Both sets of answers go into the application for Enterprise Frontier Safeguards, which is in beta.